**Which Claude Tag setting is `is_virtual`? I can't find a toggle for it anywhere.**

There isn't one. `is_virtual` can sit beside the changed settings in the `updated_fields` list of a `ccr_agent_updated` Activity Feed event, but it names no setting. It tells you that, until your request to the Claude Tag API (beta, Claude Enterprise organizations only), nobody had stored a setting or attached a Bundle on that Slack channel or workspace.

You'll see it in two places. One is a channel that was set up with no settings, for instance by Claude's first use, by a person adding Claude, or by the API. The other is a workspace where Claude was never used, unless connecting its Enterprise Grid set it up.